**I've never connected a Claude account. I opened Claude's DM in Slack and it offered me a morning brief. What happens if I click Start, or No thanks?**

Claude Tag's greeting can make that offer the first time a member without a Claude account opens the DM: a short brief each morning and a wrap at the end of each day.

**Start** sets up those two scheduled messages. They read Slack only, and they bill to your organization inside the same limits as your DMs: 7 days, $50 of usage (or the organization's **Default spend limit** when lower), and 50 sessions. Your 7 days begin then if they haven't already.

**No thanks** sets up nothing and starts nothing. A message you send Claude later starts the 7 days.